Google Analytics by Markifact, a plugin for reporting on and configuring Google Analytics in Claude, carries the Verified developer tier in the Claude marketplace. The marketplace explains what the tier means: Verified plugins come from developers whose identity Anthropic has verified. For this plugin, the developer shown on the listing is Markifact.